How many test runs does it take to choose a model and effort level? The developer of a garden-center plant-care chatbot on the Claude API sketches four model tiers against three effort notches and counts twelve combinations.

A model × effort staircase walk needs fewer. With tiers as rows and effort notches as columns from low to high, it moves monotonically from the top-left corner and traces the boundary of acceptable quality. That takes roughly tiers + effort notches cells instead of tiers × effort notches: about seven for his sketch instead of twelve. The skipped cells are the expensive corner.

The dollar saving depends on what his eval costs to run. One measured program's full grid cost about $20 all-in. On a cheap eval like that, the walk mainly buys pre-registrable discipline, meaning a procedure and quality floor that can be fixed before results arrive.